**Focus in split view**

Split view in the Claude Desktop Code tab shows two sessions side by side. Focus belongs to the pane that was opened or clicked last, and the other pane is dimmed. To change the session that a pane shows, click in that pane to give it focus, then click a session in the sidebar. **Cmd+Ctrl+W** on macOS, or **Ctrl+Alt+W** on Windows, takes the focused session out of split view.